# How to produce commentary with the variance-commentary skill

These steps follow the instructions that the variance-commentary skill gives Claude. The skill belongs to the month-end-closer agent plugin in Anthropic's GitHub repository anthropics/financial-services.

1. **Start from three data sets.** The skill works from current-period actuals, prior-period actuals and budget. All three must cover the same scope, and they are the material from which the commentary table is built.

2. **Flag the lines.** Each line faces two conditions, and it is flagged for commentary if either one holds. The first is that its absolute variance, the size of its movement regardless of direction, is at or above the firm's materiality threshold. The second is that the line is on the skill's "always comment" list.

3. **Look behind each flagged line.** Claude uses the internal-gl MCP to examine the activity underlying the line and find the driver, which is the reason for the movement. The skill names four places to look:
   - the journal-source breakdown
   - vendor mix
   - headcount delta
   - volume × rate

4. **Fill in the commentary table.** The table covers each flagged line with its figures and the driver found in the previous step.

5. **Write the narrative.** A short narrative accompanies the table. It runs 3–5 sentences and summarizes the biggest movers of the period.

The finished output therefore has two parts, the commentary table and the narrative. According to the repository's README, the agents in anthropics/financial-services do not post to a ledger, and their outputs are staged for human sign-off.